During planning for a staff workshop, a skeptical veteran teacher asks the facilitator where the ideas behind the AI session come from and who came up with them. The facilitator, a new literacy coach, only knows that she found the materials on Claude Academy and wants to give a proper answer.

The kit in the course "AI Fluency for pK-12: Train the Trainer" is based on the AI Fluency Framework. Two professors developed that framework: Prof. Rick Dakan of Ringling College of Art and Design and Prof. Joseph Feller of University College Cork. The coach can name the framework, both professors and their institutions when she answers her colleague or credits the workshop's foundations at the start of the session.